A team generating the interface for an enterprise app or a developer tool has two dependable ways to get a suitable look. It can write a concrete spec for the design it wants, or it can ask the model to lay out options first and build only after one is chosen. One of these steps is needed with Claude Opus 4.8 because its default house style of cream, serif and terracotta persists, and that style suits such products badly. The same mismatch applies to dashboards, fintech and healthcare.